An operations lead at an insurance brokerage asks whether her team can dial up or down how hard their desktop agent reasons before each move, and what turning it up would cost. According to Anthropic's May 13, 2026 article "Best practices for computer and browser use with Claude", they can. With adaptive thinking, where Claude decides how much to reason before acting, the depth is controlled with an effort level: low, medium, high, xhigh (with Claude Opus 4.7), or max. More thinking gives more reasoning per action, and it also brings more output tokens, higher latency, and higher cost. The article's example for Claude Sonnet 4.6 sets the level with two arguments to `client.beta.messages.create`:

```python
thinking={"type": "adaptive"},
output_config={"effort": "medium"},
```